**I heard Canto's Claude agents do more in engineering than close tickets, like reviewing code. Is that accurate?**

Yes, by CEO Wain Kellum's account. In Anthropic's "Voice of the CEO" interview, Kellum said agents at Canto, the digital asset management software company, were also working on code reviews, UX (user experience), and QA (quality assurance) tasks. He said this work increases the company's velocity. It comes in addition to the agents handling half of Canto's support tickets and picking up some tickets on their own, where they generate and commit the code.